**Q: A colleague told me I can reach ThoughtSpot's AI analyst from inside Claude. Is that true?**

Your colleague is right. ThoughtSpot's AI analyst is called Spotter, and it is available as a connector in Claude's connectors directory. With it, users can analyze their data, build and explore dashboards, and take actions without leaving Claude. Selling through Claude Marketplace is a separate matter that ThoughtSpot described as a wish. In Anthropic's September 23, 2026 article, Francois Lopitaux, SVP Product Management at ThoughtSpot, said "we'd like to sell our agentic products through the marketplace ourselves so our customers can do exactly what we just did," referring to ThoughtSpot's own purchase from an existing Anthropic commitment.